**Q: Writing a cleanup tool in Go. Need to list files and remove some. Which methods and types?**

Use `client.Files.List` and `client.Files.Delete` from the Anthropic Go SDK.

Listing sends GET /v1/files. `List` takes a context and an `anthropic.FileListParams`, and it returns `(*pagination.PageCursor[anthropic.FileMetadata], error)`. The items are metadata records, wrapped in the generic `pagination.PageCursor` type.

Deleting sends DELETE /v1/files/{file_id}. `Delete` takes a context, the file ID as a string and an `anthropic.FileDeleteParams`. It returns `(*anthropic.DeletedFile, error)`, so the result type of a deletion differs from the `anthropic.FileMetadata` items in the list.

```go
// params is an anthropic.FileListParams
page, err := client.Files.List(ctx, params)

// body is an anthropic.FileDeleteParams
deleted, err := client.Files.Delete(ctx, fileID, body)
```